A property management company has used its maintenance-triage instructions for months, and odd results still appear. The developer patches them by guesswork and reruns the same invented examples.

The instructions are an Agent Skill, defined in a `SKILL.md` file, and existing Skills improve through an observe-refine-test cycle between two Claude instances. One has the Skill loaded and does the work, while the other helps refine the Skill.

1. Give the Skill-loaded instance actual maintenance requests instead of test scenarios.
2. Note where it struggles, succeeds or makes unexpected choices.
3. Share the current `SKILL.md` and those observations with the authoring instance.
4. Review its recommendations and apply the refinements.
5. Retest with the Skill-loaded instance on similar requests.

The developer repeats the cycle as new scenarios arise, so each change follows real agent behavior.